**My Claude Desktop Auto mode test logged `no_verdict` with `server_no_result`. Is that my gateway's fault or the provider's?**

It can be either. This reason means no review result arrived: part of the review was dropped in transit, or the provider returned none. Compare what your LLM gateway sent upstream and returned to the client against the parts it must pass unchanged: the `dangerous-tool-use` value in the `anthropic-beta` header, the `safeguards` request field, the `safeguard_results` response field, and each `tool_use` block's `id`. If everything passed through, treat it like `server_unsupported`: use a provider and model that run the review. While Claude Code's built-in safety check hasn't ended (it ends February 16, 2027, at 18:00 UTC), you can instead turn off **Server-side Auto mode checks** for now.